**Can I disable or mirror the model catalog fetch?**

*My notes say console-managed Claude Desktop never fetches the model catalog. A colleague says it does. Who's right, and can we host a mirror instead?*

Each of you is right about different versions. Before Claude Desktop 20.10192.0, an app managed from the Enterprise Admin Console never fetches the model catalog. In 20.10192.0 or later, it fetches the catalog from Anthropic.

For those newer versions, administrators have no way to switch the fetch off or to substitute a mirror. The console, which holds your Claude Desktop 3P configuration, can't store `modelCatalogEnabled` or `modelCatalogUrl`. Update your notes to tie the old behavior to versions earlier than 20.10192.0.